**Q: We'd like a "change course" box and a "stop" button in our UI for a Claude Managed Agents run. Is either one possible before the agent finishes?**

Both map to something Claude Managed Agents (beta) supports while a session, the running agent instance, is still working.

For the "change course" box, send additional user events. Events are the messages that pass between your application and the agent, and a user event sent during the run guides the agent as it works. A user might type "skip the archived folders" partway through a long cleanup job.

For the "stop" button, interrupt the agent, which lets you change its direction. Your application has no need to wait for the run to complete before using either control.